**Q: Odd one. Our plugin isn't pinned, my API upload went through, yet `served_version_id` still shows another version. I was sure unpinned plugins always serve the newest upload.**

They normally do, but the Claude Enterprise Plugins API has a rare exception: an upload to an unpinned plugin can be stored without being served. This can happen while a version saved in claude.ai is waiting for its content scan.

You can serve your build by setting `served_version_id` to its ID, shown here in the Anthropic Python SDK:

```python
client = anthropic.Anthropic()

plugin = client.organization.plugins.update(
    "plugin_01Hq3vX8kZcN2mB7pR4tY9wL",
    served_version_id="pluginver_01Jd5sK2nQ8wE4rT6yU1iO3p",
)
```

This also pins the plugin. Later uploads then stop being served automatically, and the pin can't be removed through the API or in claude.ai.